**Sixty a minute for each endpoint?**

*I'm planning a parallel backfill against the Claude Enterprise Analytics API: one worker for skills, one for connectors, one for cost. I figured each endpoint gets its own 60 requests per minute. Correct?*

No, the workers draw on one pool. The default limit is 60 requests per minute across all endpoints of the Claude Enterprise Analytics API combined. It is counted for your organization as a whole, so giving each worker its own key doesn't change the total either. Three workers sending 30 requests a minute each would add up to 90 and go over the default, so throttle them together. If the backfill needs more than 60 per minute, contact your Anthropic account team to discuss adjusting the limit.